When a Python program needs only the stream's events and wants to keep memory use down, the Anthropic Python SDK has a lighter option than `client.messages.stream()`. The helper accumulates a message while you read, and the lighter option skips that work, so you receive an iterable of events and no assembled final message. You get this behavior by adding `stream=True` to a `client.messages.create()` call.

```python
for event in client.messages.create(
    model="claude-sonnet-5-6",
    max_tokens=1024,
    messages=[{"role": "user", "content": "Name three rivers."}],
    stream=True,
):
    print(event)
```

Here `client` is a synchronous `Anthropic` client.